**Q: I manage engineers and I'm unsure how to measure work once agents write the code. What did the Salesforce people cover when they talked to Boris Cherny?**

Measurement was one of three themes. On Office Hours with Boris Cherny, Salesforce President and CTO Muralidhar Krishnaprasad and Distinguished Architect Richard Pack explained why Salesforce scores what it calls "effective output" over lines of code. They also described how thousands of Salesforce engineers now run teams of agents with Claude Code, and how guardrails let them ship faster with fewer bugs. Cherny, who hosts the series on claude.com, created Claude Code at Anthropic.